Docfarm, a Claude marketplace plugin that hosts documents at shareable links, lets users keep changing a document after it is hosted. Its listing says anything can be edited inside Claude to push live updates instantly. Docfarm also offers two ways to protect a document: the user can set a password, or can require readers to give their names.